Fifteen conversations, not two hundred, is what a small business owner has time for when following up with customers who have gone quiet. For that reason the list should be ordered by what each relationship was worth rather than by how long the customer has been silent. Lifetime spend is the most useful measure, order frequency comes second and most recent order size third; the choice depends on what the connected data supports and must be stated. Anthropic's Small Business plugin gives Claude this ranking rule in its review-reputation skill.